A developer at a scheduling software company is asked to make the product's interface show up inside Claude. Her manager worries that the work will be usable in one assistant only.

It need not be. Claude's interactive connectors, which bring a tool's live interface into Claude, run on MCP Apps. MCP Apps is the open extension to the Model Context Protocol (MCP) that lets an MCP server bring its own interface into AI applications. Anthropic stated on November 10, 2026 that an MCP App isn't limited to Claude and can run in any AI application that supports the extension.

The developer therefore builds the interface as an MCP App. The condition to pass on to her manager is that another AI application can run it only if that application supports the MCP Apps extension.